**`sed -i` in Claude Code 2.1.309**

`sed -i` was changed in Claude Code 2.1.309 to get the standard Bash prompt and run as written. Before this version it went through a simulated file-edit preview. The change has a consequence for undoing work: like other Bash edits, an edit made with `sed -i` is no longer restored by `/rewind`.